The Super.com integration for Claude, listed in the Claude marketplace, supports two kinds of hotel price request. The narrower one concerns a specific hotel: the user asks for the cheapest room there. The wider one covers an entire city, where the user compares prices across hotels to find the best value. Both requests are made from inside Claude.